Hana builds observability dashboards for a platform team. She wants each model call that Claude Code makes to show its token usage and the model that responded, read straight from trace data.

Claude Code records model requests as trace spans named `claude_code.llm_request`. Version 2.1.331, released on November 23, 2026, added these attributes to those spans:

- `gen_ai.usage.*`
- `gen_ai.response.model`
- `gen_ai.operation.name`

Hana can chart usage from the `gen_ai.usage.*` attributes and group the results by `gen_ai.response.model`.

One detail affects her arithmetic: `gen_ai.usage.input_tokens` includes prompt cache tokens. If her dashboard added a separate count of cache tokens on top of that number, it would count those tokens twice. Because the attributes arrived in 2.1.331, she should confirm the team's versions with `claude --version` before relying on them.